**My handler marks the advice as received once the `anthropic.advisor` thread goes idle. Safe assumption in Claude Managed Agents?**

Not safe. A consultation, in which the primary thread asks its advisor model for guidance, typically produces this order in the Managed Agents beta:

1. `session.thread_created`
2. `session.thread_status_running`
3. `agent.thread_message_received` (the advice)
4. `session.thread_status_idle` with `stop_reason: end_turn`
5. `session.thread_status_terminated`

That order is typical rather than promised: the advice delivery is not guaranteed to precede the advisor thread's idle or terminated events, so neither proves the advice has arrived. Mark it received only on the `agent.thread_message_received` event whose `from_agent_name` is `anthropic.advisor`. A failed consultation never fails the agent's turn; the agent continues after a generic notice.